Knowing only the session ID is not enough to change the GitHub token on a repository mounted in Claude Managed Agents, because the update addresses the repository by its resource ID. Rotation in Go is therefore a two-call job: look the resource up, then send the new token together with the session's ID. The lookup is `client.Beta.Sessions.Resources.List`, and the write is `client.Beta.Sessions.Resources.Update`.

```go
page, err := client.Beta.Sessions.Resources.List(ctx, session.ID, anthropic.BetaSessionResourceListParams{})
if err != nil {
    panic(err)
}

_, err = client.Beta.Sessions.Resources.Update(ctx, page.Data[0].ID, anthropic.BetaSessionResourceUpdateParams{
    AuthorizationToken: "ghp_your_new_github_token",
    SessionID:          session.ID,
})
if err != nil {
    panic(err)
}
```